Some platforms setting up zero data retention (ZDR) on Covered Models for their customers should hold off on using a newly created Claude Console workspace. New workspaces follow the organization's ZDR setting when the organization has Legacy ZDR. If the organization lacks Legacy ZDR, or if it signed a separate ZDR addendum covering its customers, the step to take before routing any traffic through that workspace is to ask its Anthropic account team.